**Giving a token service the app's base URL (Zoom UI Toolkit)**

When a developer's token service for a Zoom UI Toolkit app uses the app's base URL, that URL can be supplied through the `.env` file, with the deployed app's origin as its value. Setting it is optional. The partner-built Zoom plugin for Claude, found in Anthropic's knowledge-work-plugins GitHub repository, names this standard key in its UI Toolkit environment-variables reference: `ZOOM_UI_TOOLKIT_BASE_URL`.